# Troubleshooting: Claude Tag has no warehouse to query in this channel

**Situation.** You want Claude Tag, the `@Claude` assistant in Slack, to chart a metric from your analytics tables, and you are unsure whether the channel can reach them.

**Cause to check.** Warehouse charts require the channel to have a data warehouse connection. The warehouse is the database where the analytics tables are kept, such as BigQuery or Snowflake, and the connection runs the query behind every such chart. Without it, the required setup for warehouse metrics is missing.

**Diagnosis.** Post this message in the channel where you plan to ask the question:

```text
@Claude what can you access from this channel?
```

**Fix.** When the warehouse is absent from the answer, ask an admin, who can add the connection that the channel lacks. Then send the data question in that channel.

**When the fix is unnecessary.** A missing connection does not block every chart. Claude Tag treats the history of a Slack channel as data, so questions about the channel's own activity work with no connection at all. In a triage channel, for example, it can chart the number of incoming requests and the wait before each one got a first reply:

```text
@Claude chart the volume of requests in this channel by week, and how long each waited for a first reply.
```

To tell the two cases apart, look at where the numbers are stored. Figures in analytics tables need the warehouse connection, while figures that can be read from the channel's messages do not.